**The legacy `commands/*.md` layout**

The `commands/*.md` layout is a legacy format for slash commands in Claude Code plugins. It is loaded identically to `skills/<name>/SKILL.md`, and the only difference between the two is file layout. The example-plugin README in Anthropic's claude-plugins-official repository advises new plugins to prefer the `skills/` directory format. The plugin still includes `commands/example-command.md` as a reference for the legacy layout.